# Choosing how to stop using a Claude plugin

A Claude plugin packages skills, MCP connectors, commands and agents so they can be added to Claude as one unit. In claude.ai and the Claude desktop app, there are several ways to step back from an installed plugin, and they differ in how much they take away.

Most of them start from the "your plugins" list at claude.ai/customize/plugins/yours. The same list opens from **Settings > Plugins**, or from **Customize > Plugins** when the sidebar shows **Customize**. It also includes plugins that other people share with you.

**If you want a pause**, turn the plugin off. Open it and switch off its toggle, or use its menu when the page has no toggle. Opening the plugin and turning it on again brings it back. One case is different: when the page has no toggle and you added the plugin yourself from a marketplace or the directory, the menu can't turn it off. Remove it and add it again later.

**If you only want to cut access to an outside service**, disconnect the bundled connector. It's listed under **Connectors** on the plugin's page, and the plugin remains installed afterward.

**If you're finished with the plugin**, open it, open its menu, and select **Remove** to take it off your account.

**If you're finished with a whole marketplace you added**, remove the marketplace, knowing that this also uninstalls every plugin you installed from it. Recovering means adding the marketplace again and then adding the plugins you want. A marketplace whose menu reads **Managed by your administrator** can't be removed.

On Team and Enterprise plans, a plugin your organization marks as required is always on, so you can neither turn it off nor remove it.